**Is there a checklist for refusals that get past fallback? I'd like to investigate the likeliest cause first.**

Yes. Fallback means retrying a declined Claude API request on another model, and when a refusal still comes back, these are the likely causes, from most to least common:

1. Every model declined.
2. Server-side fallback excludes the refusal's category.
3. Default routing (server-side fallback set to `"default"`) has no model for the category.
4. The fallback model couldn't run.
5. The request skipped the fallback.

Look in the response to work out which one applies: `model`, `stop_details.category`, and `stop_details.recommended_model` are the useful fields. Then retry on another model yourself, provided the category allows it.